Apollo, the sales engagement platform, experimented with other AI models before adopting Claude, and those early experiments fell short, according to Anthropic's customer story. The weak point was writing quality, which did not meet the needs of users who "don't want to spend all day thinking about outbound." Speaking of the capabilities that competing providers of large language models offered, Apollo's AI Product Lead, Tyler Phillips, noted that "the technology can be very powerful, but it's not very accessible."